Listing every tool an agent should keep is unnecessary in Claude Managed Agents (beta `managed-agents-2026-04-01`). A developer can start from all the built-in tools being on and write down just the ones to remove. The removals go in the `configs` array of the `agent_toolset_20260401` entry, each as a tool `name` with `"enabled": false`. The starting point, where the toolset's tools are on unless an exception says otherwise, comes from this setting in the same entry:

```json
"default_config": { "enabled": true }
```